Sofia's team hosts its code on GitLab. She asks Claude Code to adjust a setting of GitLab's command-line tool for just this repository, and the command comes back with a read-only error. Her file permissions look fine.

The command ran inside the Bash sandbox, the restricted environment for Claude Code's shell commands. Claude Code 2.1.323 (November 12, 2026) changed two `glab` commands to fail read-only there:

- `glab config set` when it has neither `--global` nor `--host`
- `glab config edit --local`

Both should be run outside the sandbox. Sofia opens her own terminal in the repository folder and makes the change herself:

```bash
glab config edit --local
```

For `glab config set`, the change named only the form without `--global` or `--host`, which is the form Claude had tried on her behalf.